The Etherscan connector for Claude works through the Etherscan API V2 and gives Claude read-only access to onchain data, meaning data recorded on a blockchain. A single endpoint serves all of the 60+ EVM chains it covers. Ethereum, BNB Chain, Polygon, Arbitrum, Optimism and Base are the networks its marketplace listing names, with more included beyond those six.